Which Claude models accept an operator instruction inside `messages[]` without any beta header? In the Opus family, Claude Opus 4.8, Claude Opus 5, Claude Opus 5.5 and Claude Opus 5.6 do. So do Claude Fable 5, Claude Fable 5.1 and Claude Fable 5.2, along with Claude Mythos 5, Claude Mythos 5.1 and Claude Mythos 5.2. Claude Sonnet 5.5, Claude Sonnet 5.6 and Claude Haiku 5.5 complete the list. The Claude API feature is the mid-conversation system message, written with `role: "system"`; check platform availability too.